**Q: We've connected a few outside apps so that their Claude usage goes on our Anthropic bill, and I've lost track of them. Where can I see which ones are connected and what they're costing us?**

Open the Linked platforms page in the Claude Console. It lists every app that your organization has connected through linked billing, the beta feature that bills your organization directly for Claude usage in third-party apps. For each app, the page shows what it has cost you this month.

The same page is where you manage the links: you can set monthly spend limits there, and a user with the Admin or Billing role can unlink an app.